**Q: If I make our platform lead a Claude Admin, should I add Claude User and Claude Viewer too so she isn't missing anything?**

One grant is enough. Claude Models on Google Cloud (Anthropic managed) has three predefined IAM roles, which are bundles of its permissions, and they nest. From smallest to largest:

1. `roles/claude.viewer` (display name Claude Viewer)
2. `roles/claude.user` (Claude User), which includes everything in `roles/claude.viewer`
3. `roles/claude.admin` (Claude Admin), which includes everything in `roles/claude.user`

Since Claude Admin contains Claude User, and Claude User contains Claude Viewer, your lead gets the permissions of all three from `roles/claude.admin` alone. By the same logic, nobody holding `roles/claude.user` needs `roles/claude.viewer` added on top.